**Marking a refresh "lost" before it's even sent**

*Code review question. Anthropic's Linked billing refresh sample writes `hold_reason="lost"` to the store first and makes the HTTP call second. Isn't that backwards?*

The order is deliberate. In Claude Platform OAuth (beta), sending a replaced refresh token again can end the customer's link. A process that stops mid-refresh can't record anything, so the Python sample saves the hold in advance, and it stays in place after a crash:

```python
tokens = load_tokens(connection_id)
if tokens.on_hold:
    raise hold_error(connection_id, f"Reason: {tokens.hold_reason}.")
# ...
held = replace(tokens, on_hold=True, hold_reason="lost")
save_tokens(connection_id, held)
# only now is the refresh token sent
```

`replace` comes from `dataclasses`, and `hold_error()` builds a `RefreshOnHoldError`. Any later `refresh_connection()` call finds `on_hold` set and raises that error without sending the token, so a crash can't cause a second send.